**Q: Campfire plus Claude: what are the hard numbers?**

A: Anthropic's case study on Campfire, an accounting software provider for high-growth tech companies, reports three results for customers of its Claude-powered platform. Monthly close time, the time needed to finalize each month's books, fell by three days per month on average. Time spent on bank reconciliation, the job of checking company records against bank statements, dropped by 90%. Reporting time was cut by 50%. The three-day figure is an average across Campfire's customers, and all three numbers describe time saved by those customers' accounting teams.